A `--settings` file can stop Claude Code from starting as of version 2.1.323. Start-up halts when two conditions hold together: the file isn't valid JSON, and it has a `sandbox` key. The value of the key makes no difference, since the changelog says the stop applies even to a `sandbox` key that turns the sandbox off.